**Two aging secrets and one afternoon**

A solar installer has a customer quoting app under a Claude Console organization, while its staff belong to a Claude Enterprise organization. Each has an administrative script with an old secret, and the developer hopes to generate both successors from one screen.

Both secrets are Admin API keys, which manage and report on an organization, and a replacement is created like any new key for that kind of organization. The Claude Console organization creates a new Console Admin API key. The Claude Enterprise organization creates a new Enterprise Admin API key in claude.ai: under **Organization settings** > **API**, click **Create key**, name it, and select its scopes. That takes the primary owner role, or the organization owner role for Compliance API scopes only. Each script is then switched and checked before its old key is deleted.